Suppose an active security risk turns up in an MCP feature after its deprecation SEP has already reached Final. The Model Context Protocol's timeline can still be shortened: a short new SEP is written that references the original one, and it records the Core Maintainers' approval, given under the governance decision process. Had the risk been known earlier, the approval would be recorded in the deprecation SEP directly. SEP-2596, created 2026-04-17, names the follow-up document an expedited-removal SEP.